**An error about the AWS region in Python code that used to run**

When a Python deployment had no AWS region configured, earlier Anthropic SDK versions filled the gap with `us-east-1`. That fallback ended on August 20, 2026. A deployment upgraded to Python SDK v1.0 with no region set got an error instead of a default. The class responsible for the new behavior was `AnthropicBedrock`, and configuring a region avoided the error.